**Q: If I've made an animation in Claude Motion, I can move it over to Runway to finish it, right?**

Right. Animations can be exported from Claude Motion to Runway, the creative AI platform for generating and editing video, images and audio. Once the animation is in Runway, you can add generated footage, voiceover and music to it. Runway's Claude Marketplace listing presents this under the heading "Finish what you start in Claude." The workflow runs in that order: the animation begins in Claude Motion, gets exported, and receives its additional footage and audio in Runway.